cosign, version 3 or later, is one of five things required to build Claude Enterprise MCP tunnel images for a network forward proxy that intercepts TLS. The other four are Docker, a container registry, your choice of certificate option, and the copy of the forward proxy's root certificate authority (CA) certificate that your network team holds. These items are prerequisites only if you build images for TLS interception.